A gap that involves a prohibition, not a process requirement, goes to the top of the list no matter when enforcement begins. Other factors also shape the order: whether there is a hard deadline backed by active enforcement and real penalties, how effort compares with impact (revising policy wording costs little, whereas adding human oversight to a deployed system costs more), and whether the gap spans multiple entries in the use case registry, the company's record of the AI it runs. These four sorting criteria make up Step 4 of `reg-gap-analysis`, a skill in Anthropic's claude-for-legal AI Governance plugin.